`refusal` is one of two `stop_reason` values that should terminate a streaming loop over the Claude TypeScript SDK's beta tool runner; `schema_enforcement_failed` is the other. A refusal can cut a `tool_use` block off mid-input, so that turn's tools must never run. A schema enforcement failure means the output never matched the schema. Test for both after `finalMessage()`.

```typescript
class TruncatedToolInput extends Error {}

const message = await messageStream.finalMessage();
if (message.stop_reason === "refusal") break;
if ((message.stop_reason as string) === "schema_enforcement_failed") {
  throw new TruncatedToolInput("output never matched the schema");
}
```